First your acknowledgment, next a blank line, next one line for each download event in the order you listed them, and last the tab summary if one is rendered: this is how Claude reads a result from the Claude API's browser use tool (`browser_toolset_20260801`). No member is exempt from the download part, not even `zoom` or `switch_tab`, and a result without text gets a new text block for it. You therefore don't need to describe downloads yourself. The API builds these lines from `browser_state.state_changes` and places them ahead of the `Tab Context` footer.